# Code review: a first draft of an MCP tool in Python

The draft below uses version 2 of the MCP Python SDK on a local server started with `mcp.run()`, which communicates over stdio (standard input and output). The booking API behind it is fictional.

```python
@mcp.tool()
async def do_it(room_id: int, day: date, hour: int):
    print("Booking room")
    ...
    return f"No room has the ID {room_id}."
```

**1. Claude can't tell what this tool does.** The function body never reaches Claude. The SDK builds a tool definition in which the function name is the tool name, the docstring is the description and the type hints become the input schema. Rename the function `book_room` and add a docstring such as "Book a room for one hour. Use an id from find_available_rooms."

**2. `hour: int` allows hour 99.** A type hint checks the type and nothing more. Constrain the range, where `ge` sets the lowest allowed value and `le` the highest:

```python
from typing import Annotated
from pydantic import Field

hour: Annotated[int, Field(ge=0, le=23)]
```

**3. The `print()` call won't be visible.** Standard output on a stdio server is reserved for MCP messages and goes to the app running the server, such as Claude Code. Use `logging`, which writes each line to standard error immediately:

```python
import logging

logger = logging.getLogger(__name__)

# Inside a tool:
logger.info("Booking room")
```

**4. The failure looks like a success.** A returned string counts as a successful result, whatever it says. Raise `ToolError`, imported from `mcp.server.mcpserver.exceptions`, to mark the result as failed:

```python
raise ToolError(
    f"No room has the ID {room_id}. "
    "Call find_available_rooms to look up the room's ID."
)
```